**Memory imports into Claude are experimental**

Memory import, the Claude feature that brings memories over from other AI providers on the web and Claude Desktop, is experimental and still in active development. At this stage, Claude may not always successfully incorporate the memories a user imports. The caution applies to both the new memory experience and the legacy memory experience, which is the older version of memory from chats.